**Claude Code mods with no organization mod settings**

Mods, the plugins that run code inside Claude Code, are on when an organization has set no mod settings of its own; this is the default in v2.1.286 and later. A user then has two ways to get one. They can install a plugin containing a mod from any marketplace that the organization's plugin settings allow, or they can load a mod from a directory with `--plugin-dir`.